Marta builds a tool that lets an AI assistant see her architecture firm's project material: some public web pages, a folder of drawings, a code repository and a list of building materials kept in a database. She needs a consistent way to give each item an address.

Model Context Protocol (MCP) resources fit this job. A resource is data that an MCP server shares with clients as context for a language model, and each one is uniquely identified by a URI. Version 2026-07-28 of the MCP specification defines three standard URI schemes: `https://` for web resources, `file://` for resources that behave like a filesystem, and `git://` for Git version control integration.

That list is not exhaustive. Implementations are always free to use additional, custom schemes, so Marta can define her own for the materials database, provided it follows RFC 3986.